**Describing the no-extra-cost and within-limit results**

The no-extra-cost result (best at no more than today's cost) and the within-cost-limit result of Claude API latency work are described the same way. Each lists seconds, quality, cost per task and the number of runs behind it, followed by what every kept change contributes. One configuration can turn out to be both results, and the report says so when that happens. If a latency target was given, each result states whether it meets the target.